Yuki manages a customer support team that tracks a product launch in one Slack thread. Every morning Claude posts a scheduled status update, and each update used to arrive as a separate message in the channel. She copied them into the launch thread by hand to keep the discussion together.

Those updates come from a scheduled routine in Claude Tag, work that Claude runs on a schedule in a Slack channel. The Claude Code 2.1.269 release (September 11, 2026) improved these routines: a routine run could now reply in an existing thread instead of always posting a new top-level channel message.

A run of Yuki's morning routine can therefore reply in the launch thread itself, next to her team's comments. Replying in a thread was added as something a run can do, so top-level posts are simply no longer the only outcome.